**When Claude says it can't read a public channel**

A support lead wants every complaint ever posted in #customer-escalations grouped by theme. Claude replies that it can't read the channel, which puzzles him because the channel is public. He starts copying messages over by hand.

In Claude Tag (Claude in Slack), searching and reading in full are different. Claude's Slack search covers public channels in the workspace, but it returns only what the search finds. Reading a public channel's full history requires Claude to be a member of that channel.

To add it, the support lead opens #customer-escalations and runs this from inside the channel:

```text
/invite @Claude
```

With Claude as a member, it can read the channel's full history. This applies to public channels. A private channel is readable only from inside it, so an invitation there lets Claude work in that channel but not read it from elsewhere.